**How tool search in the Claude Agent SDK finds a tool**

Tool search is the Claude Agent SDK feature that keeps tool definitions out of the context window until the agent needs them. While it is active, the agent starts with a summary of the available tools and runs a search whenever a task calls for a capability it has not loaded. It covers registered tools from remote MCP servers and from custom SDK MCP servers, in both the TypeScript and Python SDKs.

A search compares the agent's query with two pieces of text for each tool: the name and the description. The wording that a tool's author chose therefore affects whether the agent discovers that tool.

Take two possible names for a Slack tool. `search_slack_messages` states the action, the service and the object, and it surfaces for a wider range of requests than `query_slack` does. Descriptions behave the same way. "Search Slack messages by keyword, channel, or date range" contains specific keywords and matches more queries than the generic "Query Slack".

| Field | Matches fewer requests | Matches more requests |
| :- | :- | :- |
| Name | `query_slack` | `search_slack_messages` |
| Description | "Query Slack" | "Search Slack messages by keyword, channel, or date range" |

Each search returns only a short list: by default, up to five of the most relevant tools. Those tools are loaded into context and remain available on later turns until the SDK compacts the messages in which the agent discovered them. After that compaction the agent searches again the next time it needs them, and each search adds one round-trip.